**Redirects in `$.http.fetch` (Claude Code mods API)**

`$.http.fetch`, the method a Claude Code mod's hooks call on the mods API (`$`) to make network requests, follows up to five redirects. When a redirect leads to a different origin, it keeps only four of the request headers the mod set: `accept`, `accept-language`, `content-type`, and `user-agent`. All other headers are dropped. A request that depends on one of the dropped headers, such as `Authorization`, can fail after that redirect.